"We know what Claude cost us last month, but not who spent it." That complaint reaches the developer who maintains the finance tools at a regional airline, where crew training, route planning and customer care each work in their own claude.ai projects on Claude Enterprise.

The Usage and Cost Analytics API can split the total in three ways: by claude.ai project, by project tag, or by both at once. A project tag is a label on a project, made of a key such as `cost_code` and a value such as `CC-4410`. Grouping by both shows each project's spend next to its cost code. In Python, the grouping is passed to `client.beta.organization.analytics.cost.list`:

```python
group_by=["claude_project_id", "tags.claude_project[cost_code]"]
```

This breakdown is in beta, and its beta header is `analytics-usage-cost-2026-08-24`. It is available only to Claude Enterprise organizations.